**Keeping colors on older versions when a mod also styles messages**

A Claude Code mod that combines a message style with colors or a backdrop for the Desktop app's Code tab has its call rejected on Claude Code versions before v2.1.329, which don't accept `style` or `sound`. The workaround is a retry: log the caught error, then repeat the call with those two left out. The parts belong in a single `$.theme.set` call from a single mod, because each call replaces the whole theme. In JavaScript:

```javascript
try { await $.theme.set({ colors: theme, style }) }
catch (error) {
  $.ui.log(error.message)
  await $.theme.set({ colors: theme })
}
```